The **Claude Code** page of the Enterprise Admin Console, at **Organization settings > Products > Claude Code**, takes a JSON object in the same format as `managed-settings.json`. It is for restrictions that have no console field, such as deny rules or a list of blocked models. The admin enters the object and clicks **Save changes**. This example denies reads of the `secrets` folder in the current directory, blocks one model, and turns off workflows:

```json
{
  "permissions": {
    "deny": ["Read(./secrets/**)"]
  },
  "deniedModels": ["claude-opus-4-6"],
  "disableWorkflows": true
}
```